Deciding when clearing starts, how many tool uses survive, how much must go and which tools are spared takes four fields in one Claude API edit. These Python SDK arguments to `client.beta.messages.create(...)` set a 30,000-input-token threshold, retain 3 tool uses, clear a minimum of 5,000 tokens (an optional field) and spare `web_search`:

```python
betas=["context-management-2025-06-27"],
context_management={
    "edits": [
        {
            "type": "clear_tool_uses_20250919",
            "trigger": {"type": "input_tokens", "value": 30000},
            "keep": {"type": "tool_uses", "value": 3},
            "clear_at_least": {"type": "input_tokens", "value": 5000},
            "exclude_tools": ["web_search"],
        }
    ]
},
```

This configures tool result clearing, a beta context editing strategy. Async tool calls answered with `status: "running"` are never cleared and don't count toward `keep`.